**Q: Where's the actual spec for async tasks in MCP? I want the full details before I implement anything.**

Look in the `modelcontextprotocol/ext-tasks` repository on GitHub, at https://github.com/modelcontextprotocol/ext-tasks. It holds both the full specification and the documentation for MCP Tasks, the Model Context Protocol extension that lets a server hand back a durable task handle for a long-running operation instead of blocking on it. Whether you are building the client side, which polls with `tasks/get`, or the server side, which creates the tasks, that repository is the complete reference to implement against.